Portfolio-rebalance-review, a skill in Anthropic's Claude for Financial Advisors plugin, tells Claude to coordinate wash sales across a household's accounts when preparing the draft rebalance plan. The check extends to every household account whose holdings and tax-lot detail Claude actually gathered. When it couldn't cover all of the accounts, the skill directs Claude to say so.